**Claude calculated everything straight from our own spreadsheets, so the impact report's numbers must be right. I can send it to funders as is, correct?**

Not yet. Always verify the critical metrics against your source records before distributing an impact report written with Claude. Claude excels at analyzing data and shaping it into compelling narratives, but the cross-check is still your step to take, even when the figures came from files you uploaded. For a tutoring nonprofit, that could mean comparing the number of students served, the test score gains and the financial totals with the original records. Accurate information helps keep the trust of funders, board members and donors.